Auditing an app's store listing, finding rival apps, analyzing feedback, following keyword ranks, searching the stores and setting shared rules for tool calls each have their own skill: `aso-audit`, `competitors`, `feedback-analysis`, `keyword-tracking`, `search` and `using-appfollow`, in that order. These six ship alongside a connection named Appfollow, whose address is `mcp.appfollow.io`. The Claude marketplace plugin that bundles them is AppFollow AI Toolkit.